**Keeping a shared canvas in sync across Zoom participants**

For everyone in a meeting to see the same drawing, local and remote lines can pass through one rendering function. Incoming strokes are handed to `drawStroke`, which also paints the user's own lines:

```javascript
function drawStroke(stroke) {
  ctx.beginPath();
  ctx.moveTo(stroke.from.x, stroke.from.y);
  ctx.lineTo(stroke.to.x, stroke.to.y);
  ctx.strokeStyle = stroke.color;
  ctx.lineWidth = stroke.width;
  ctx.lineCap = 'round';
  ctx.stroke();
}

onRemoteStroke((stroke) => {
  drawStroke(stroke);
});
```

Every mouse movement made while drawing on the HTML canvas yields one such stroke, sent out with `broadcastStroke(stroke)`. The In-Meeting Apps guide of the Zoom plugin, in Anthropic's `knowledge-work-plugins` repository, presents this as its collaborative whiteboard.